**Q: Ran the new-user sign-up check from our Claude connector listing once. How do I get back to a clean slate for round two?**

Three resets make you a new user again: remove the connector from Claude, delete the test account that now exists in your product, and log out of your product. Then add the connector from the listing and click **Continue with Claude** in the dialog box as before.

When a run from the listing fails, ask Anthropic support to turn the dialog box off while you fix the cause, because it can't be limited to testers once it's on. Switching it off takes about 2 hours. Sign-up from your connector is in beta, so its behavior can change.